**Q: Beginner question! A cost value from Claude's cost report says "2500". Did we really spend two and a half thousand dollars?**

You spent $25. The legacy Usage and Cost API's cost endpoint, `/v1/organizations/cost_report`, reports all costs in USD, but it expresses them in the lowest unit of the currency, which is cents. It also returns them as decimal strings rather than as numbers. Your code therefore has two jobs: parse the string as a decimal value, then divide by 100 before showing dollars. With that conversion, "2500" becomes $25.00 and "100" becomes $1.00. Any spending threshold that you compare against these values has to use the same unit, so a $50 threshold is 5000 in cents.